A support engineer at a publishing house gets a ticket about a Claude Tag session that could not reach a website. A teammate pastes in two identifiers, one for the rule and one for the group it belongs to, and she wants to read that rule without scrolling through all the others. Get Bundle Domain in the Claude API's beta organization endpoints does this. A Bundle Domain is a rule in a Claude Tag Bundle that allows or blocks requests to a host, and this call retrieves exactly one:

```
GET /v1/organizations/claude_tag/bundles/{bundle_id}/domains/{domain_id}
```

She puts the Bundle's identifier in `bundle_id` and the rule's identifier in `domain_id`. Without the final `/{domain_id}` segment, the same `GET` becomes List Bundle Domains, which returns all the hosts that the Bundle allows or blocks instead of a single rule.